# How to rebuild the legacy daily report on the Usage and Cost Analytics API

These steps move a daily report from the legacy Usage and Cost API (`/v1/organizations/usage_report/messages`, `/v1/organizations/cost_report`) to the beta Usage and Cost Analytics API, using the Python SDK.

**1. Keep what still works.** Your credential, the `anthropic-version` header, `starting_at` and `ending_at`, the `[]` suffix on array parameters, pagination field names, token and cost field names, and the usage widths `1m`, `1h`, and `1d` are unchanged.

**2. Add the beta header.** Each request needs `anthropic-beta: analytics-usage-cost-2026-08-24`. The SDK sends it for you.

**3. Ask for days explicitly.** `bucket_width` defaulted to `1d`. Its replacement, `time_bucket_width`, has no default, and leaving it out yields totals for the whole range. The cost endpoint now takes `1m` and `1h` buckets and every filter too.

**4. Reuse your `group_by[]` and set `limit=1000`.** The limit counts rows per page (1 to 1,000, default 20), where it used to count buckets.

```python
import anthropic

client = anthropic.Anthropic()

rows = client.beta.organization.analytics.usage.list(
    starting_at="2026-09-01T00:00:00Z",
    ending_at="2026-09-08T00:00:00Z",
    time_bucket_width="1d",
    group_by=["model"],
    limit=1000,
)

for row in rows:
    print(f"{row.starting_at} {row.group.model}: {row.usage.total_tokens}")
```

**5. Reassemble the days.** Legacy `data` held oldest-first buckets, empty ones included, each with a `results` list. Now it holds rows ranked by `order_by`, each with its own `starting_at` and `ending_at`, dimensions under `group`, and metrics under `usage` or `cost`. Group them by `starting_at`; adding `order_by=time&order=asc` returns them chronologically.

**6. Fill the gaps.** Combinations without usage or cost have no row, so insert zeros for absent days. Skip recent days, whose data may be pending: refreshes typically take up to 4 hours and sometimes 24, against about 30 minutes for legacy usage and daily for legacy cost.